**Q: I've got an `identity_changed` finding from owner-liveness-sweep. Can I just run `refresh` so the baseline picks up the new account id and the failure clears?**

That won't work. In the `owner-liveness-sweep` action of anthropics/claude-plugins-community, `refresh` refuses to run while any `identity_changed` finding is present, that is, while a recorded owner login resolves to a different GitHub account id than `.github/owner-baseline.json` holds. Those findings have to be resolved first by reviewing the affected entries.

Even when it runs, `refresh` never rewrites an existing recorded id. It is an additive-only update: it adds live owners that aren't yet baselined, and it prunes orphans, the baseline owners whose entries have left the corpus.